**Troubleshooting: the SDK rejects the `multiagent_20261001` block**

*Symptom.* A Python or TypeScript project creates a Claude Managed Agents (beta) agent with dynamic workflows, the feature that lets an agent write a workflow and start a run of many agents. The type checker flags this argument, or has no types for the `workflow_run.*` events:

```typescript
multiagent: { type: "multiagent_20261001", workflows: { type: "enabled" } },
```

*Likely cause.* The installed SDK is older than the release that added dynamic workflows. That release defines `BetaManagedAgentsMultiagent20261001Params` for the block, under that one name in both Python and TypeScript, and covers every `workflow_run.*` event with a type.

*First fix: upgrade.* Move to a release that has the types. For Python, the minimum is 1.13.0, so a project still on a 0.x version has to upgrade. After that, use the SDK's own types for the block and the events.

*Second fix: go around the SDK.* When the project's owner declines to upgrade, or no release for the language has the types yet, build the request with cURL or `ant`, and leave a note that the SDK should be upgraded. With `ant apply`, the agent is described in an agent file, and the `multiagent` block belongs in that file's YAML frontmatter:

```yaml
multiagent:
  type: multiagent_20261001
  workflows:
    type: enabled
```

*What not to do.* Don't cast the block so that an older SDK accepts it, and don't cast the events either. Silencing the type checker is ruled out too. The two supported routes are a newer SDK or a request built through cURL or `ant`.